**Limiting attempts during device sign-in**

Submitting sign-in codes over and over from one address runs into a per-IP rate limit, following RFC 8628 §5.1, and a POST that comes from another origin fails the same-origin requirement. Both controls are enforced by the device-verification page in Claude apps gateway, where Claude Code users enter their `user_code`. They are one of the ways the gateway's design accounts for developer laptops not being trusted.